Two engineers on a greenhouse-control assistant disagree over lunch. Their agent never asks Claude for a JSON answer; it only gives Claude tools for opening vents and starting sprinklers, each marked `strict: true`. One engineer assumes that the retention terms for schema-shaped answers have nothing to do with those tools.

On Claude Platform the terms do apply. Setting `strict: true` on tools is called strict tool use, and it goes through the same grammar pipeline as structured outputs, the feature that makes Claude's response follow a JSON schema. The Zero Data Retention (ZDR) eligibility of structured outputs is "qualified", and that qualification covers strict tool use as well. Prompts and Claude's outputs are not stored. The JSON schema alone is cached, for up to 24 hours since it was last used. Restrictions apply to Covered Models.